**Decision guide: three security choices when nobody does security full time**

This guide is for small organizations, solo developers and open-source maintainers without a security team. The recommendations come from Anthropic's article "Preparing your security program for AI-accelerated offense."

**If you can do only one thing, what should it be?**
Turn on automatic updates. Do so for your operating system, your browser and each application that has the option. Anthropic rates this as the single most effective action available to you, and once it is set it requires no ongoing effort.

**Should you run your own database, authentication or email?**
Anthropic says to prefer a managed service, meaning one operated by a provider, over self-hosting. The benefit it describes comes from using a provider that has a security team: that provider then carries the burden of patching. If price is the objection, Anthropic's answer is that a managed service of this kind almost always costs less than one incident.

**How should you sign in to an account?**
Check whether the account supports passkeys or hardware security keys, and use them wherever it does. Anthropic gives these reasons:

| Sign-in method | What Anthropic says about it |
|---|---|
| SMS codes | Can be intercepted |
| Passwords | Get reused |
| Hardware key | Cannot be phished |

The recommendation covers every account that supports these methods.